An industry analyst is filling in a table of companies that build on Anthropic's models. For each row he needs a sector, a company size, a region, the Anthropic product in use and any cloud partner. His next row is a maker of research software for biotech scientists.

Anthropic's customer case study on Benchling supplies each entry. It gives the industry as life sciences, with a second tag, Beneficial Deployments. The company size is listed as small and the location as North America. The product is the Claude Platform, and the partner is AWS (Amazon Web Services). The AWS entry matches how the company reaches the model: Benchling, an R&D platform for biotech, is built on AWS infrastructure and uses Claude in Amazon Bedrock.